**`unauthorized_client`, `invalid_client` and `invalid_scope`**

These errors can come back when you refresh a customer's tokens in Linked billing (Claude Platform OAuth, beta). Like any `4xx` other than `429` or `invalid_grant`, they mean nothing was revoked: fix the cause and resend.

* `unauthorized_client`: `error_description` usually names the cause, such as a missing default workspace or `offline_access` no longer on your app.
* `invalid_client`: your client assertion, the JWT that authenticates your app, failed.
* `invalid_scope`: the request sent a `scope` parameter, or `billing:attribution` is no longer on your app.